Monday morning leaves a sales development rep staring at hundreds of prospect names with no sense of where to begin. He would rather call the few companies where a partner relationship gives him an opening, and he wants a reason attached to each name.

In the Crossbeam Skills plugin in the Claude marketplace, the `crossbeam-ecosystem-prospecting` skill addresses this. Its listing says it turns a company's partner ecosystem into "a ranked, reasoned prospecting list." The method is to cross the company's prospects against partners' customers. The result answers three questions: which prospects are worth working now, why each one is on the list, and what the warm way in is. For the rep, the ranking supplies an order of work, the reasons explain each choice, and the warm way in offers an alternative to a cold approach.